`--verbose`, abbreviated `-v`, expands the plan printed by `ant apply`, the Claude CLI command that creates and updates Claude API resources from files. With the flag set, the plan shows unchanged resources and full field values. These two commands are equivalent:

```bash
ant apply --verbose
ant apply -v
```